**Adding a slow structural check without disturbing earlier thinking**

An architecture firm's design assistant on the Claude Messages API carries Claude's thinking blocks from turn to turn with preserved thinking. The developer wants to add a beam-load analysis that takes several minutes and reports back mid-conversation, and fears that inserting its output will trip the prefix check, which looks at the earlier part of the conversation.

Async tools are supported with preserved thinking. A running result (sent while the call is in progress) and a late result (delivered afterward) are both new content at the end of the conversation, so they pass the prefix check.

Changes to existing content are the risk. Adding the wait tool entry later, or editing a result that comes before a response with a thinking block, can fail the check. What happens after a failed prefix check depends on the model.